**AWS or Aws? I jump between SDK languages and keep mistyping the Claude Platform on AWS client class.**

It depends on the language, so one spelling won't carry over. The exact names are:

- Python: `AnthropicAWS`
- TypeScript: `AnthropicAws`
- C#: `AnthropicAwsClient`
- Ruby: `Anthropic::AWSClient`

Python and Ruby put `AWS` in capitals, while TypeScript and C# write `Aws`. C# and Ruby end the name in `Client`, and Python and TypeScript do not.

Ruby is an easy one to get wrong after working in C#, because the C# habit produces `AwsClient`, which raises a `NameError` in Ruby. The correct Ruby construction is `Anthropic::AWSClient.new`, with region and workspace ID passed as arguments or set in the environment.